A failed install of a plugin or marketplace from managed settings became visible in two places with release 0.3.341 of the Claude Agent SDK for TypeScript. One is a new stderr line, which reaches stdout in apps that merge the two streams. The other is the init message, where managed plugins absent for that reason are reported in `plugin_errors`. An app that checks this list may start failing that check after upgrading.